Expiry of a signing certificate doesn't invalidate a signature that includes a trusted timestamp. Because every signature has one, Windows keeps accepting builds signed with the certificate whose SHA-1 thumbprint is `0D7581D2C51C59DF686C3000C70BF543F9F6C6CB` even once it has expired. Those builds are versions through 0.1.60 of the Claude Science desktop app for Windows, signed by Anthropic, PBC. Access to the now-closed standalone app ran until December 16, 2026, and until January 8, 2027 for Enterprise.